On her first week as an intern, Mei is handed an empty Electron project and told to make it open Zoom meetings. Her instinct is to write the "Join" button first, but she wonders what must happen before it can work.

Two things come first in the Electron Meeting SDK lifecycle recommended by the Zoom plugin for Claude, a partner-built plugin in anthropics/knowledge-work-plugins. Step one initializes the SDK wrapper, described as the `zoom_sdk` level init. Step two authenticates with an SDK JWT (JSON Web Token) through the auth service. Joining or starting a meeting is step four and goes through a different service, the meeting service, once meeting parameters and settings controllers have been configured in step three. The plugin warns that controller operations before successful authentication or join usually fail or no-op, meaning they do nothing.